Stitching aerial photos takes several minutes, so a drone-survey agent on Claude Opus 5.5 spends long stretches waiting for its processing tool. The developer thought the idle time was ideal for condensing the chat history and scheduled the cleanup there.

That is the one moment to avoid. Claude Opus 5.5 has preserved thinking on the Claude API, and compaction (replacing older history with a summary) must never happen in the middle of a tool round. A round is open while an assistant turn contains a `tool_use` block that is still waiting on its `tool_result`. That assistant turn has to go back to the API with its thinking intact.

Before compacting, the agent should check whether any `tool_use` lacks its `tool_result`. If one does, it postpones the cleanup, sends the result along with the untouched assistant turn, and compacts once the round has finished.